**Making an approved connector appear in Claude's directory**

Anthropic's approval of a remote MCP server or MCP App doesn't put it in the Connectors Directory on its own. The author has one more action to take, which is to open the developer portal at claude.ai/directory/manage, go to the connector's page, and select **Publish**. Servers whose users connect at differing addresses face an extra condition. If the submission chose either option under **Users connect to different URLs** in the Connection step, publishing has to wait until the listing carries the **Verified** label.